**Q: I've got an `anthropic_federation_rule` running in one workspace and need a second. My guess is that editing `workspace_id` moves the rule rather than adding to it. Am I reading that right?**

Yes. In the Anthropic Terraform provider (public beta), `workspace_id` is the ID of the workspace to enable the rule in, and changing it disables the rule in the old workspace. To add workspaces, use the separate `anthropic_federation_rule_workspace` resource.

Removing the argument behaves differently from changing it: removal leaves the rule's workspaces as they are. Keep in mind that `workspace_id` is required unless `applies_to_all_workspaces` is `true`, the setting that enables the rule for every workspace in the organization.